People outside your connected Slack workspace can sometimes invoke Claude in a channel they share with you, even though their own workspace isn't paired. This happens with Claude Tag on a Slack Enterprise Grid where yours is the only paired Claude organization. To limit them, an Owner uses the ordinary Claude Tag restriction on who can use Claude, since that restriction extends to people from unpaired workspaces on the Grid.